**Q: Before our architecture review, I want to compare what each vendor says about paying for Claude on Amazon Bedrock. Is that one reference or several?**

Expect three references from two companies. Anthropic's contribution is part of the Claude Platform documentation, under the heading "Cloud platform pricing." The other two come from AWS. One is the Amazon Bedrock pricing page at https://aws.amazon.com/bedrock/pricing/. The other is the Bedrock pricing guide in the Bedrock user guide, at https://docs.aws.amazon.com/bedrock/latest/userguide/bedrock-pricing.html. All three are pricing resources for teams that call Claude through Amazon Bedrock's `bedrock-runtime` endpoint, which serves the `InvokeModel` and `Converse` APIs. Put the Anthropic reference next to the two AWS links and your review covers both companies.